**Organization administration in the Anthropic Rust SDK**

The Anthropic Rust SDK groups its organization administration methods under a beta namespace, reached with `client.beta().organization()`. From there a program can work with invites, users, workspaces, service accounts, external storage, the workspaces of federation rules and the data controls of Google projects. All of these call endpoints that begin with `/v1/organizations/`. Every method accepts a single typed params struct, and awaiting the call yields the method's return type.

Three of these resources show the pattern well.

*Workspaces.* On `client.beta().organization().workspaces()`, `create(WorkspaceCreateParams)` sends `POST /v1/organizations/workspaces`. A single workspace lives at `/v1/organizations/workspaces/{workspace_id}`, where `retrieve(WorkspaceRetrieveParams)` issues a GET and `update(WorkspaceUpdateParams)` issues a POST. Those three methods return `BetaWorkspace`. The collection is read with `list(WorkspaceListParams)`, a `GET /v1/organizations/workspaces` that returns `Page<BetaWorkspace>`.

*Invites.* On `client.beta().organization().invites()`, `create(InviteCreateParams)` maps to `POST /v1/organizations/invites` and `retrieve(InviteRetrieveParams)` maps to `GET /v1/organizations/invites/{invite_id}`. Each produces a `BetaOrganizationInvite`. Calling `list(InviteListParams)` performs `GET /v1/organizations/invites` and produces `Page<BetaOrganizationInvite>`.

*Users.* The `client.beta().organization().users()` resource differs from the other two because it lacks a `create` method. It reads one user with `retrieve(UserRetrieveParams)` and changes one with `update(UserUpdateParams)`, a GET and a POST respectively on `/v1/organizations/users/{user_id}`, and both return `BetaOrganizationUser`. Its `list(UserListParams)` method calls `GET /v1/organizations/users` and returns `Page<BetaOrganizationUser>`.

Across these three resources, `list` wraps the resource type in `Page<...>`, while `retrieve` returns the type directly. Where an `update` method exists, it uses the POST verb on the same path as `retrieve`.